A museum's legal officer, Ingrid, is reviewing a contract with a photographer. It says nothing about whether the museum may put the images on its website. A colleague insists that permission is obviously understood, and Ingrid is unsure that a court would agree.

The idea in play is an implied license, meaning one read in where the written grant is silent. The `/ip-clause-review` skill in the ip-legal plugin of Anthropic's claude-for-legal repository lists it among the topics to flag in its jurisdiction note. According to the skill, common-law jurisdictions may read in an implied license where the written grant is silent, while civil-law jurisdictions tend not to.

The governing law can therefore change the outcome, and the skill has Claude state which jurisdiction governs the agreement. Ingrid receives a draft for attorney review, which is not a legal conclusion.